The box office of a regional theatre sells tickets through a site that has to work on opening night. Its contractor proposes letting patrons log in with their Claude accounts and is asked how settled that option is.

Signing in with Claude on Claude Platform is a Beta Service, and it might not be suitable for production use. While the beta lasts, its endpoints, parameters and behavior can change, so code written against it today may need revising later. It is prerelease software, provided under the developer's agreement with Anthropic, such as the [Commercial Terms of Service](https://www.anthropic.com/legal/commercial-terms), and under the [Service Specific Terms](https://www.anthropic.com/legal/service-specific-terms). The same status covers sign-in connections, the lasting links between an app and a user's Claude account. The contractor should read those terms and tell the theatre about the beta status before the ticket site depends on it.